A stolen token stays usable to the thief until it expires, so the JWTs that a Linked billing (beta) back end presents to `auth.claude.com`, Anthropic's authorization server, should not live long. The upper bound is the maximum lifetime of the issuer, set at 1 hour unless changed. These JWTs come from the developer's identity provider and show that a request was made by the developer's app. Each one is known as a client assertion.